Speeding up delivery across hundreds of services is the purpose for which one Anthropic customer uses Claude Code, the agentic coding tool that runs from the command line. That customer is Ramp. Anthropic described this use in its October 28, 2025 debugging article, "Fix software bugs faster with Claude," where Ramp serves as the example of faster incident resolution.